A product manager is choosing an AI model for a system that will decide whether customers get their money back. A wrong answer costs either cash or goodwill, so she looks for a company that faced the same choice.

Kodif, a customer support automation platform, evaluated multiple AI models and saw mixed results. It then selected Claude for two reasons given in Anthropic's case study: superior accuracy, and deployment flexibility in Amazon Bedrock, through which Kodif runs Claude on AWS.

Kodif's co-founder and CEO, Chyngyz Dzhumanazarov, tied the decision to the riskiest workflows. "Claude 3.5 Sonnet delivers the best accuracy, which is crucial for our highly sensitive use cases like refunds and cancellations," he said. The product manager should note that this is Kodif's judgment about Claude 3.5 Sonnet specifically, following its evaluation of several models.